**The Confirm button for adding a repository in Claude Tag**

The **Confirm** button is what Claude Tag posts in a Slack thread when you ask it to add another repository partway through. Make the request in plain words:

```
add acme/data-pipeline
```

Selecting **Confirm** approves the addition. If the repository isn't allowed for that channel, Claude tells you after you confirm.